**Q: Once the search turns up a code that matches the note, that code goes straight onto the claim, correct?**

Not yet. The icd10-cm-skill, the ICD-10-CM diagnosis-coding skill in the healthcare plugin of Anthropic's anthropics/healthcare repository, adds a confirmation step after the search. Claude finds a candidate with the ICD-10 Codes connector's `search_codes` tool, then confirms the chosen code with one of two other connector tools, `lookup_code` or `validate_code`. Either one satisfies the instruction. The skill's stated reason is that every code on the claim must be valid and billable. A matching description in the search results identifies the code to check, and the confirmation is required for each code that Claude chooses.